**Comparing request logs by eye to find what changed**

Chidi has spent an afternoon diffing saved requests from his museum-guide chatbot. The value of `cache_read_input_tokens`, the tokens read from the prompt cache, keeps dropping, and he has already ruled out edited messages, five-minute gaps and large attachments as far as he can tell.

Cache diagnostics on the Claude API does the comparison for him. On every request he adds a `diagnostics` field holding the id of the previous response, or null on the first turn. In Python, with `previous_response` being the prior turn's response, the argument is:

```python
diagnostics={"previous_message_id": previous_response.id}
```

The response then says what changed since the previous request: the model, the system prompt, the tools or the messages. If it names the messages, Chidi resends earlier messages exactly as they were first sent.